A genealogy service turns a customer's family tree into a book-length history and emails the finished file. The Python developer knows streaming is advised for outputs this large but dreads writing code to stitch fragments together.

That code isn't needed. In the Anthropic Python SDK, `stream.get_final_message()` consumes the stream for you and hands back the complete `Message` object, identical to the result of a non-streaming call:

```python
client = anthropic.Anthropic()

with client.messages.stream(
    max_tokens=128000,
    messages=[{"role": "user", "content": "Write this family's history..."}],
    model="claude-sonnet-5",
) as stream:
    message = stream.get_final_message()

print(next(block.text for block in message.content if block.type == "text"))
```

The call goes inside the `with` block, and no events are handled along the way. The last line reads the text from the first content block of type `text`. This pattern fits when the application has no need to process events as they arrive.